`app:notification:read` and `app:notification:write` are classic Zoom OAuth scopes grouped under the category Special&ChatBot. The first is described as "View chat app notification" and the second as "View and Manage chat app notification". Although the descriptions differ, the classic scopes reference in the Zoom plugin of Anthropic's knowledge-work-plugins repository associates both with the same single API, "Send app notifications".